**Q: If `inference_geo` isn't a thing on Bedrock, Foundry, or Google-managed Claude, what do people use to control location there?**

Each of those platforms has its own mechanism in place of the `inference_geo` request parameter.

- **Amazon Bedrock** and **Claude Models on Google Cloud (Google managed):** the endpoint URL or inference profile that you call determines the inference region.
- **Claude in Microsoft Foundry:** deployments hosted on Azure can use the US Data Zone Standard deployment type, which keeps inference within the United States.

In these cases the choice is made through what you call or deploy, not through a field in the request. The parameter itself is available on the first-party Claude API, Claude Platform on AWS, and Claude Models on Google Cloud (Anthropic managed).